**New to Managed Agents here. I want to change which tools my session's agent has. What do I send, and will it wipe the old ones?**

Send `agent.tools` to the Claude API's beta Update Session endpoint, `POST /v1/sessions/{session_id}`. It does overwrite the old list: the array you supply becomes the session's full tool list, so include every tool you want to keep. Omit `tools` and the current list stays; pass an empty array and the list is cleared:

```json
{
  "agent": {
    "tools": []
  }
}
```

Each entry can be one of three types: `BetaManagedAgentsAgentToolset20260401Params`, `BetaManagedAgentsMCPToolsetParams` or `BetaManagedAgentsCustomToolParams`. The change is only valid for a session created from an agent or deployment reference, and only while it isn't running.